A company that should have funding data can still come back empty from `get_rounds_of_funding_from_identifiers`, the S&P Global tool for detailed funding rounds. The response is to retry with the company's legal entity name or its `company_id`, and then, when identifiers were not validated beforehand, to call `get_info_from_identifiers(identifiers=["Company"])` to see whether the company exists. If that lookup is empty as well, the company may not be indexed yet or may be too early-stage. The funding-digest skill of the S&P Global plugin in anthropics/financial-services sets this out as Rule 1.